**Claude archived a session without asking me**

*I was sure Claude always needs my OK before archiving one of my other sessions in the Claude Desktop Code tab. Today it did it with no prompt. Did something break?*

Check the permission mode you were using. Normally you get an approval card before Claude archives a session, but there are two exceptions: in Auto mode and in Bypass permissions mode, Claude can archive a session without showing one. If you want to be asked, switch to Manual. To bring back the session that was archived, open it from your archived sessions and select **Unarchive**.